Priya, a solutions architect, has been asked to scope speech-to-text work for several teams at once: one has single uploads, another an old audio library, a third a web page with a microphone. She wants to know which patterns have already been mapped out.

The partner-built Zoom plugin for Claude, kept in the anthropics/knowledge-work-plugins GitHub repository, helps plan, build and debug Zoom integrations. Its `scribe` skill, which covers Zoom Scribe transcription, describes six high-level scenarios:

1. On-demand upload transcription
2. Batch S3 archive transcription
3. Zoom recording export plus re-transcription
4. Compliance/QA processing
5. A customer support voice-to-insights pipeline
6. Browser microphone incremental transcripts

Priya's three teams match the first, second and sixth scenarios. The sixth carries a warning: it is best kept as a lightweight demo or constrained fallback, and truly live audio belongs with the `rtms` skill.